A reviewer named Hana notices that a pull request to Anthropic's Rust SDK keeps a hand-typed list of variant names. She worries that nobody will notice when the API spec changes and the list doesn't.

The anthropic-sdk-rust `CLAUDE.md` describes a tripwire test for this. A tripwire asserts no behavior. It compares a hand-written list with the generated type that the list was derived from, and it fails when the spec changes one without the other. Its failure message or comment names the hand-written code to update.

Hana first checks whether the test is needed at all. The compiler or type checker can be the tripwire, and a list that it already checks against the generated type needs no test. The file calls tripwires a stopgap: the goal is for the generator to emit anything that depends on generated output, and each tripwire goes away once it does.